**I'm wiring the trash icon in my chat sidebar to `delete_session()`. That just hides the session, right?**

It does more than hide it. In the Python Claude Agent SDK (v0.1.51 or later), `delete_session(session_id, directory=...)` removes the session's transcript file, which makes it a hard delete. For a user-facing UI, a soft delete is usually the safer default: tag the session with a marker string and leave tagged sessions out of the list view, so the data stays recoverable.

```python
from claude_agent_sdk import list_sessions, tag_session

tag_session(session_id, "__hidden", directory=DEMO_DIR)
visible = [s for s in list_sessions(directory=DEMO_DIR) if s.tag != "__hidden"]
```

`DEMO_DIR` stands for your project directory. Your own code does the filtering, and passing `None` as the tag clears it again.